**Review of a runbook: ending a Claude Admin API session**

A teammate submitted this runbook for getting an `org:admin` access token with the latest `ant` CLI, to be run in a shell kept for administration:

```bash
unset ANTHROPIC_API_KEY
ant auth login --profile admin --admin
export ANTHROPIC_AUTH_TOKEN=$(ant auth print-credentials \
  --profile admin --access-token)
# Do the admin work, then close the shell.
```

**Comment 1: record the starting profile.** Put `ant profile list` first. The asterisk in its output identifies the active profile, which you need for cleanup.

**Comment 2: closing the shell is only part of the cleanup.** It undoes the `unset` and `export`, which affected that shell alone. The login, however, made `admin` the active profile for your other shells too. Until you switch back, clients there that use the active profile can act as an admin, with a sign-in that can make organization-wide changes where a usual one is limited to one workspace.

**Comment 3: add both cleanup branches.** With another profile available, reactivate the one you noted, for instance `ant profile activate default`. With no other profile, run `ant auth logout --all`. That command revokes the tokens on the server and removes every profile and credential.

**Comment 4: switching back leaves a credential on disk.** The `admin` profile retains it. If the next admin session won't need it, run:

```bash
ant auth logout --profile admin
```

This revokes the profile's tokens on the server and deletes its credential.

**Comment 5: cover people who keep the shell open.** They should unset `ANTHROPIC_AUTH_TOKEN` and, if they use it, set `ANTHROPIC_API_KEY` again.